Bearer tokens and model IDs from Claude in Amazon Bedrock (`bedrock-mantle`) are not accepted by Claude Managed Agents on Amazon Bedrock (beta). The SDK calls the managed agents feature through a different client from the `bedrock-mantle` one. Both clients ship in the same packages, so getting the managed agents client means installing the latest SDK version, or upgrading an existing installation with a package manager.